The `clean_gone` command in the commit-commands plugin (GitHub repository anthropics/claude-plugins-official) specifies what Claude should report once its commands have run. Claude is told to provide feedback on which worktrees and which branches were removed. When no branch is marked as [gone], the status for a branch deleted on the remote but still existing locally, the instruction is to report that no cleanup was needed.